`invite-secondary-users` is a skill included in the Amazon Selling Partner plugin, the beta Claude marketplace plugin that links a Seller Central account to Claude. Its description says it helps the account owner, an administrator or a permissions manager of a Seller Central account invite their secondary users to use the Selling Partner plugin.